**Q: I heard that batch requests to Claude reject some parameters. Is effort one of them? I'd like low effort for simple sentiment labels, in Python.**

Effort is allowed. A request in a Message Batch can't set `stream`, `speed`, `fallbacks` or `max_tokens: 0`, and it can't use async tools (the wait tool, or `status` on a `tool_result`). Effort goes in `output_config`, inside each request's `MessageCreateParamsNonStreaming`. Anthropic's batch sentiment-classification example pairs Claude Haiku 5.5 with low effort:

```python
Request(
    custom_id="classify-0",
    params=MessageCreateParamsNonStreaming(
        model="claude-haiku-5-5",
        max_tokens=1024,
        output_config={"effort": "low"},
        messages=[{
            "role": "user",
            "content": "Classify as positive/negative/neutral (one word): It's okay, nothing special."
        }]
    )
)
```

The 1024 is deliberate: Claude Haiku 5.5 thinks by default, and thinking counts toward `max_tokens`.